**Q: Installing deps for the Accounting Email Listener (email-agent, claude-agent-sdk-demos)?**

The quickest route is the bundled setup script. Mark it executable, then run it:

```bash
chmod +x setup_listener.sh
./setup_listener.sh
```

If you would rather do each step yourself, create a Python virtual environment (an isolated folder for the project's packages), activate it, and install the requirements:

```bash
python3 -m venv venv
source venv/bin/activate
pip install -r requirements.txt
```

The two routes are alternatives, so pick one. Either prepares the Gmail labeling script, `accounting_email_listener.py`, to run.